**Cost fields in Claude Code PreModelSwitch input**

A PreModelSwitch hook runs in Claude Code v2.1.251 or later before a requested model switch is applied. Its input carries five cost fields: `context_tokens`, `prompt_cache_warm`, `cache_ttl`, `estimated_cache_write_usd` and `pricing`. Together they describe what it costs to re-send the conversation to the new model, which lets the hook display that figure while the switch is still pending. For `/model opus` in a Sonnet 5 session, sample values look like this:

```json
{
  "context_tokens": 182340,
  "prompt_cache_warm": true,
  "cache_ttl": "5m",
  "estimated_cache_write_usd": 1.1396,
  "pricing": "catalog"
}
```